**Choosing where a Bedrock agent's model runs**

Where the model of a Claude Managed Agents agent runs on Amazon Bedrock is decided by a geography prefix such as `us.`, `eu.` or `global.`. That prefix starts the inference profile ID, as in `us.anthropic.claude-sonnet-5-5`. When creating the agent with the beta `POST /anthropic/v1/agents` endpoint, you put the inference profile ID in the `model` field. Two forms are accepted: the string alone, or an object whose `id` holds between 1 and 256 characters.

```json
{"model": {"id": "us.anthropic.claude-sonnet-5-5"}}
```